Recruiters who prepare offers again and again in Claude Cowork will want their templates and tone to stay attached to the work. The starting point is the offers folder for the role, which already holds the files Claude uses for the offer package. To keep templates and tone in place, turn that folder into a project.